Over lunch, an engineer on a knitting-pattern assistant refreshes the same bucket listing for the tenth time. She filed the team's answer to one of Anthropic's investigation requests at nine that morning, and the request still shows as unresolved. She starts drafting a bug report.

The report is premature. The request is a Safety Case, part of Enterprise Frontier Safeguards (beta) on Claude Platform, and her answer is a response file in the `review-responses/` prefix of the Case bucket. Anthropic looks at that prefix on a schedule rather than on each write, so a team should allow a day. During that first day, `status.type` reading `open` in the Safety Case file says nothing about whether her file is good. If it is still `open` once a day has passed, she should check the file against the validity rules and replace it.